A code-review bot has a homemade function that guesses how hard each pull request is and sets a fixed number of tokens the model may spend reasoning. The developer is moving the bot to Claude Fable 5.2 and wonders where that number now goes.

The function was written for extended thinking, the manual `budget_tokens` mode that belongs to earlier models. Claude Fable 5.2 (`claude-fable-5-2`) uses adaptive thinking instead, and that is its only thinking mode. With adaptive thinking, the model decides how much to think. It is always on for Claude Fable 5.2 and cannot be turned off.

The control that remains is the effort parameter, which steers thinking depth and defaults to `high` for this model on the Claude API. The developer can retire the token-guessing function and choose an effort level for each kind of review the bot performs.